Remarks made by outside guests on a video call are captured in the notes and transcript that Claude produces. Those guests won't see Claude answering in the call's chat: on such calls Claude puts its notice there and gives no replies in it. Anthropic set out this handling of external participants for Claude Meetings, which it announced in beta on November 12, 2026.